**I mark my Claude Managed Agents job as done whenever `span.outcome_evaluation_end` shows up, but sometimes more evaluation events follow. Why?**

That event closes one evaluation cycle, and there may be more. In Claude Managed Agents (beta), an outcome is a goal that you define for the agent to work toward. Its evaluation emits `span.outcome_evaluation_start` at the beginning, `span.outcome_evaluation_ongoing` as a heartbeat while it proceeds, and `span.outcome_evaluation_end` when a cycle completes.

Check the result before treating evaluation as over. With `needs_revision`, another cycle follows. The four terminal results are `satisfied`, `max_iterations_reached`, `failed` and `interrupted`. Have your handler keep listening on `needs_revision` and wrap up only on one of those four.